**Q: I'm new to sorting Claude changelog updates for my company. How was the one about API keys and telemetry destinations categorized, so I know where it belongs?**

Anthropic's Claude changelog filed that entry under the department "IT and admins" and the account type "API". It is dated December 16, 2026 and titled "Console API keys can now only view and test telemetry destinations." The entry announced that API keys, Admin API keys among them, can view and test telemetry destinations but cannot modify them. Adding, changing or deleting a destination now takes OpenTelemetry settings in the Console, an admin sign-in to the ant CLI (a command-line tool), or a service account's `org:admin` token.